Choosing between programmatic and manual provisioning changes how credentials arrive, not which ones a running MCP tunnel stack needs on Claude Platform (research preview). The stack's proxy container must prove itself in inner TLS, the handshake it performs with Anthropic's back end, and it does so with a server certificate signed by a CA that is registered on the tunnel. The stack's cloudflared container must authenticate the connection it dials out, and the credential for that job is the tunnel token.